**`_build_options()` in `_shared/agent_base.py`**

`_build_options()` is a function in `_shared/agent_base.py`, part of the shared framework that every breakout uses in Anthropic's Agent SDK workshop (`anthropics/agent-sdk-workshop`). It translates a breakout's config, the component picks and system prompt from `config.py`, into SDK options. The function follows the same pattern as `build_options()` in `01-guided-demo/agent.py`, and the workshop suggests comparing the two to understand the plumbing.